**We're about to turn on chat and task retention in Claude Desktop. I've told users to pin anything they want to keep, and I figure nothing disappears until the full period has passed after rollout. Sound right?**

Both assumptions are mistaken. With `chatSessionRetentionDays` or `taskSessionRetentionDays` set (the managed-configuration keys that delete chats or tasks after a number of days without activity, in third-party mode only), pinned sessions are deleted too. Deletion can also start soon after the app gets the period, so do not count on a full period of grace after rollout.

What counts as use is opening a session or a project. Older versions of Claude Desktop are the exception, because opening does not count as use there.